Java code that talks to the Claude API needs the client types in scope, and the Anthropic Java SDK keeps them in their own pair of packages. The base prefix is `com.anthropic.client`, and the second one adds `.okhttp` at the end. Between them, these packages supply `AnthropicClient` and `AnthropicOkHttpClient`. If the compiler can't find either name, these imports bring them in:

```java
import com.anthropic.client.okhttp.*;
import com.anthropic.client.*;
```